"Qualified" is the Zero Data Retention (ZDR) eligibility of structured outputs on Claude Platform, and restrictions apply to Covered Models. Prompts are not stored, and neither are Claude's outputs. The JSON schema alone is cached, for up to 24 hours since last use. Strict tool use (`strict: true` on tools) falls under the same terms because it uses the same grammar pipeline.